The plan for a stand-up comedy set organizer was simple: flip one workspace setting so that every model call runs in the US. The app uses Claude Models on Google Cloud (Anthropic managed), and there the Claude Console shows the relevant settings as read-only.

On this platform every workspace allows all inference geos (the geographies where the model may run) and defaults to `"global"`. Workspace geo, which governs storage at rest, isn't configurable either. US-only inference requires `inference_geo: "us"` on each request, using a Claude 4.6 or later model. A small Python SDK helper keeps call sites from forgetting it:

```python
def ask(client, text):
    return client.messages.create(
        model="claude-opus-5-6",
        max_tokens=1024,
        inference_geo="us",
        messages=[{"role": "user", "content": text}],
    )
```

Any call that bypasses the helper and omits the parameter runs under `"global"`.